**Worked Example: A Contract Question and the LegalZoom Connector for Claude**

Suppose a small business owner has a contract to sign and wants to know whether an attorney should look at it. This example follows the LegalZoom connector's description in the Claude marketplace and matches tools to stages by their names. The listing gives no required order of tool calls, so the sequence is illustrative.

1. **Scanning the contract.** The listing says the connector scans legal documents in real time to identify critical risks and important clauses.

2. **Deciding whether to bring in an attorney.** In the same workflow, the connector advises on when to engage an attorney, and the owner can share notes in advance.

3. **Moving to a professional.** If the contract turns out to require professional expertise, the owner is routed directly into LegalZoom's network of vetted attorneys, which the listing says gives timely, jurisdiction-specific guidance.

4. **Gathering consultation details.** Four tools have names that fit this stage. Entitlements correspond to `check-attorney-consultation-entitlements`, topics to `get_consultation_topics`, locations to `get_valid_locations`, and attorney availability to `get_attorney_availability`.

5. **Sending the contract for review.** Three more tools fit here by name. `request_attorney_review` asks for an attorney review, `prepare_document_upload` prepares the upload of a document, and `attach_document_to_attorney_review` attaches a document to the review.

Contract questions and small business matters are the two kinds of issue that the listing names as examples, and this owner's case is both.